**Stable public URL for an n8n workflow via the ngrok plugin for Claude: possible? Is it free?**

Yes on both counts, going by the ngrok plugin's listing in the Claude marketplace. Among the things a user can ask Claude to do, the listing includes "give a webhook or n8n workflow a stable free public URL." The same request therefore covers a plain webhook as well as an n8n workflow. A separate routing task appears next to it on the listing: a user can ask Claude to route two services on one domain, so that both are reached through the same domain.